`client.beta().organization().analytics().summaries()` is an organization analytics resource in the beta namespace of the Anthropic Rust SDK. It has a single method, `list`, whose argument is `SummaryListParams`. The method calls `GET /v1/organizations/analytics/summaries`, and awaiting it returns `Page<BetaAnalyticsSingleDayActivitySummary>`, a page whose items have the type `BetaAnalyticsSingleDayActivitySummary`.

```rust
// params: SummaryListParams -> Page<BetaAnalyticsSingleDayActivitySummary>
client.beta().organization().analytics().summaries().list(params).await
```